**`schema_enforcement_failed`: cause, frequency, response**

`schema_enforcement_failed` is a Claude API stop reason tied to strict tool use (`strict: true`). It can follow a call that breaks its schema or names a client tool missing from the request, and it does so in rare cases. On models later than Claude 5.5, such a mismatch can also just leave fewer calls in the response, without an error. When this stop reason appears, discard the response and run none of its tool calls.